A marketing lead watches colleagues drift to their email whenever his emerging trends slide appears. It has four sections, each stacked with nested bullets, and redrawing it by hand would take his afternoon.

Claude for PowerPoint can convert bullet-heavy slides into native PowerPoint visuals. He tells Claude: "Convert the slide into a visual layout with four blocks, one per trend. Each block should have the trend name, the key metric or growth figure, and one sentence on why it matters." Claude produces four evenly spaced content blocks in the template's color scheme and fonts. In each block, the trend name becomes a subheading, the most important number is pulled out, and a concise description follows. The dense list turns into a layout the audience can scan.